Halfway through updating his team's Claude workflow from the beta, Andre gets stuck. He converted the turn limit and the model into command-line flags with matching names, but the line holding the team's standing instructions to Claude has no obvious counterpart.

This input is the exception. When the Claude Code GitHub Action (`anthropics/claude-code-action`, which runs Claude Code inside GitHub workflows) is upgraded from beta to v1, `custom_instructions` has no flag of the same name. It becomes `--append-system-prompt`, placed in `claude_args`, the input that passes CLI arguments to Claude Code. Andre removes the `custom_instructions` key and supplies its text through `--append-system-prompt` in the `claude_args` string, alongside flags such as `--max-turns` and `--model` that replaced `max_turns` and `model`.